**Which 4-series model IDs still work with the Messages API?**

*Legacy service, not ready to move to the 5 generation. Which Claude 4.x IDs are supported, and do they need date suffixes?*

Six are on the Claude Messages API's supported list. Four have no date suffix: `claude-opus-4-8`, `claude-opus-4-7`, `claude-opus-4-6` and `claude-sonnet-4-6`. Two are written with a date: `claude-opus-4-5-20251101` and `claude-haiku-4-5-20251001`. Before settling on one, note that Claude Opus 4.5 is deprecated on Anthropic-operated platforms. Claude Sonnet 4.5 is absent from the list and is retired on those same platforms, and all requests to a retired model fail. Partner-operated platforms set their own retirement schedules.